**`inferenceModels` is required for Bedrock Mantle**

`inferenceModels` is a required key when Claude Desktop on 3P (Claude Desktop using third-party inference) runs on Amazon Bedrock Mantle, the Anthropic-native API surface of Amazon Bedrock. In the in-app configuration window, the administrator meets this requirement by adding at least one **Model list** entry under **Models**. The reason is that Mantle has no model-list endpoint, which makes model discovery unavailable for this provider.